An operations manager at an accounting firm maintains an inventory of the firm's software. A partner asks her to add a Claude plugin for QuickBooks Online and Xero bookkeeping, and the inventory form has a field for the parts that the tool works through.

The plugin is NumbersGame, and its listing in the Claude plugin marketplace names two parts. One is the NumbersGame MCP servers, given in the plural. The other is a skill called NumbersGame Wizard. The listing says that the plugin's bookkeeping inside Claude happens "through the NumbersGame MCP servers and the NumbersGame Wizard skill," so both belong in the field. For the form's line on purpose, she can copy the tasks that the listing attributes to NumbersGame: month-end close, book reviews, bank feed coding, reconciliations and client reports.